Sketching a design on a whiteboard, the author of a Ruby true-crime newsletter tool lists what she needs to learn about handling a refused Claude request: where the logic plugs in, what has to be tracked, and whether the server can take part. She expects to piece the answers together from several places.

One folder addresses her list. The feature is refusal fallback, and the Anthropic SDK repositories for every language except Rust include runnable example programs for it. They cover three things:

- client-side middleware registration
- fallback state
- the server-side `fallbacks` param

For Ruby, the programs are under `examples/` in `https://github.com/anthropics/anthropic-sdk-ruby`. She reads them for all three topics, runs them, and takes the exact Ruby syntax from there. Translating an example written for another language is the thing to avoid.